**My Zoom chatbot config wants something called a Bot JID, and I've clicked all over without seeing one. Where does it come from and what does it look like?**

The Bot JID is a Zoom chatbot credential needed only for the Chatbot API, and it shows up only after Chatbot is enabled in the Features tab. The Team Chat setup guide in the Zoom plugin (Anthropic's `knowledge-work-plugins` repository) gives the path: open Features in the left sidebar, make sure the Chatbot toggle is on, expand the Chatbot section, and scroll to Bot Credentials. You'll find Bot JID (Development), for testing, and Bot JID (Production), for live apps. The format looks like `v1abc123xyz@xmpp.zoom.us`.